**Q: I've built a few tool-calling agents. If a StockPilot task says "send a personalized alert for each of the top 10", does Claude call the Slack tool ten times?**

No. For a task that explicitly asks for one alert per SKU, the notify-templates skill in the StockPilot workshop (anthropics/cwc-workshops) has Claude fill the template once per SKU and write every line to the outbox file in one Bash command. Its sketch loops over rows from `batch_days_of_cover.py`:

```bash
python -c '
import json
rows = [...top-10 from batch_days_of_cover.py...]
with open("/mnt/user/sinks/outbox.jsonl", "a") as f:
    for r in rows:
        f.write(json.dumps({"channel": "ops", "sku": r["sku"],
                            "message": f":warning: Low stock — {r[\"sku\"]} ..."}) + "\n")
'
```

The skill says not to call `send_slack_alert`, or any subagent, once per SKU, because that spends N model round-trips on template-filling.